The knowledge-synthesis skill in Anthropic's enterprise-search plugin states that "Every claim in the synthesized answer must be attributable to a source." It uses two forms of attribution: inline for direct references, and a "Sources:" list at the end of the answer for completeness. In its inline example, ~~cloud storage is a placeholder for a connected tool:

```
Sarah confirmed the REST approach in her email on Wednesday.
The design doc was updated to reflect this (~~cloud storage: "API Design Doc v3").
```